`name`, `description` and `system` are the text fields of a CreateAgent request in Claude Managed Agents (beta), and each has its own length rule. `name` is required and takes 1-256 characters. `description` is optional, with a ceiling of 2048 characters. `system`, the agent's system prompt, is optional too and allows up to 100,000 characters. The other required field is `model`, so this body is enough:

```json
{
  "name": "triage-bot",
  "model": "claude-opus-5-6"
}
```